**Q: Our admin accepted the ZDR terms two minutes ago, yet listing eligibility list versions on the Claude API still says 404. Is something broken?**

Possibly not, since access can take a few minutes. For a 404 on the beta request that lists versions of Anthropic's zero data retention (ZDR) eligibility list, check two things: that your company accepted the Platform Zero Data Retention terms, and that your credential belongs to the organization that serves your end customers (the customers you offer ZDR to). Ask your Anthropic account team if the 404 continues, or if the response's `data` list is empty.

One case is not a fault. If your end customers apply to Anthropic directly, you don't get the list, so the 404 is expected.